Every time Rafael comes back to his copy of the email agent demo (anthropics/claude-agent-sdk-demos repository), the items he added yesterday are gone, although the data is supposed to survive across sessions.

When state does not persist in the demo's UI State and Components System, three things deserve a look. The SQLite database must have the `ui_states` table, and the migration should be run if it is needed. The state ID must be consistent across get and set calls, which is easy to ensure with one variable in the TypeScript action:

```typescript
const stateId = 'my_state';
const state = await context.uiState.get<MyState>(stateId);
await context.uiState.set(stateId, newState);
```

Finally, the folder `.logs/ui-states/` under `agent/custom_scripts/` contains the state update logs, where Rafael can look for yesterday's changes.